**Q: Checking my understanding of Idira Secure AI Agents, the Palo Alto Networks plugin for Claude: access policy can go as fine as a single tool, and requests get logged?**

Both points match what Palo Alto Networks states in the plugin's listing. It describes three things that happen to every request. First, the request is tied to two identities, the signed-in user and the agent. Second, it is checked against a deny-by-default policy, meaning access is refused unless the policy allows it, and that check goes down to the individual tool. Third, the request is recorded in the audit log. The listing applies all three steps to every request, so identity, policy check and audit record go together.